**Adding a trace destination: which route, which platform?**

Users of the first-party Claude API add one in the Console or through the Admin API. Users of Claude Platform on AWS add one in the Console or through Amazon's gateway, with SigV4 and IAM. Destinations receive API spans, the beta form of OpenTelemetry tracing for the Messages API and Managed Agents, which Microsoft Foundry, Vertex AI and Amazon Bedrock do not support. Tracing on those three relies on the other beta form, emitted in the application by the SDKs and offered on all five platforms: SDK spans.